**Client-side tool use in a Claude support chatbot**

Client-side tool use is the Claude API functionality that lets Claude take actions and retrieve information dynamically, with the application running the tools that Claude requests. In a customer support chatbot, it adds capabilities such as generating an insurance quote during a conversation. The work begins with a list of the external tools or APIs that the prompt should use. Anthropic's Python car insurance example, built on `claude-opus-5-6`, starts with a single tool named `get_quote`, which calculates the quote.